**The `account_profile` scopes for Zoom Rooms**

`account_profile` is the resource in the scopes for the two Zoom Rooms Account profile endpoints. According to the granular OAuth scopes reference of the partner-built Zoom plugin, in Anthropic's knowledge-work-plugins repository, Get Zoom Room account profile uses the `read` action and Update Zoom Room account profile uses the `update` action. Each comes in an `:admin` and a `:master` variant.

```text
zoom_rooms:read:account_profile:admin
zoom_rooms:read:account_profile:master
zoom_rooms:update:account_profile:admin
zoom_rooms:update:account_profile:master
```